A frontend team replacing Claude Sonnet 4.6 with Claude Sonnet 5 has design and frontend defaults to review, together with literal instruction following, tool use triggering, effort and thinking-depth calibration, and response length. Anthropic explains those differences in "Prompting Claude Sonnet 5." If the team works with Claude Opus 4.8 instead, it will find the same five areas plus subagent control addressed in "Prompting Claude Opus 4.8."